Citations in the Claude API, the references that connect Claude's claims to passages in your documents, are limited to text. Images can't be cited. For a PDF, the API extracts the text and chunks it into sentences, and those sentences are what Claude can point to. Pictures inside the PDF remain outside the reach of a citation, even though the file is a supported document format.